If the budget permits, a team can now begin sizing its first design, the v0, for 10-20x the scale it perceives. That is Sachin Malhotra's position, and he links it to a shift in what counts as over-engineering: he sees the idea beginning to fade slightly, or at minimum its threshold rising much higher. The argument is one of the lessons in "Agentic coding is straining CI," his September 14, 2026 article on Anthropic's test impact analysis service.